# A conversation about putting Claude Fable 5.2 in a comparison table

Two engineers were building a table of Anthropic's results on its SWE-bench Pro subset, drawn from a public software engineering benchmark.

**Noor:** I have Claude Fable 5.1 at 92.3% solved and $1.19 USD per solved task. Can Claude Fable 5.2 go in the next row?

**Tomas:** Not against that number. It came from one run at default effort on August 26, 2026, counted over 478 problems. Claude Fable 5.2 comparisons use 463.

**Noor:** Where did 15 problems go?

**Tomas:** Claude Fable 5.2 was graded in containers with no network access, and on those 15 the reference solution fails offline. Even on the shared 463, the Claude Fable 5.1 and Claude Opus 5.5 figures were graded with network access. The problems match, but the grading setup does not.

**Noor:** How many Claude Fable 5.2 runs are there?

**Tomas:** One at `low` effort and one at `high`, each limited to 16,384 tokens per turn. The limit cut off 8 of the 463 `high` attempts, all scored as failures, and none at `low`. A safety monitor in the evaluation environment stopped one more `high` attempt. Its changes passed the tests, yet it counts as failed. Without it, `high` would be 96.5%.

**Noor:** I planned a column headed "default effort."

**Tomas:** Write the level in each row, because defaults differ. Claude Fable 5.2 defaults to `high` on the Messages API, and Claude Sonnet 5.5 defaults to `high`. Claude Opus 5.5 defaults to `medium`.

**Noor:** And the cost column?

**Tomas:** Mark Claude Fable 5.2's costs as estimates. Anthropic's metering was applied to each attempt's token totals rather than to individual requests.